**In Claude Academy's Meridian demo, Haiku was the cheapest per completed task. So Haiku won, right?**

It didn't. Meridian, the fictional consultancy in that August 2026 demo, had set an accuracy floor of 90%, the share of its 50 project reports that a model had to get right. Claude Haiku 4.5 completed 42 of 50, which is 84%, so it wasn't a candidate even though its $0.0009 per completed task was the lowest figure.

Claude Sonnet 5 and Claude Opus 5 both got 50 of 50 and cleared the floor. Between those two, cost decided: Sonnet 5 came to $0.0020 per completed task and Opus 5 to $0.0046, so Meridian picked Sonnet 5. That outcome holds for that task and prompt at August 2026 rates, and results will differ on newer models.